Both APIs and all models: that is the coverage Skills get on three platforms. An application built on the Messages API and an agent built with Managed Agents can each use them, whichever Claude model is selected. The platforms with this coverage are Claude Models on Google Cloud (Anthropic managed), Claude Platform on AWS and the Claude API. The feature is Agent Skills, which package instructions and resources for Claude to load on demand.